An organization can have an allowlist of GitHub accounts for the Claude GitHub App. Switching that allowlist on or off is recorded by the Compliance API, and so is any change to which accounts are on it. These cases share a single activity type in the feed at `GET /v1/compliance/activities`, named `github_app_link_allowlist_updated`.